Sharing a kernel with the node is the cost of running agent sandboxes as ordinary containers. With no sandboxed runtime in between, a flaw in the kernel can let an agent take over the node and all of its pods. Self-hosted Claude Managed Agents on Kubernetes permits this arrangement for nodes where both gVisor and Kata are impossible to run. The runtime used in that situation is the standard container runtime, `runc`.